Troubleshooting the upgrade is the first response when a new release of self-hosted Claude Managed Agents misbehaves. It applies in two situations: the new release doesn't start, or the agent in a freshly started test session can't run a command. Rollback to the old release comes second, only when you can't fix the cause. Because the upgrade's database migration can't be undone, a rollback might require restoring a backup, which loses everything written after that backup was taken.